**Replies that run slightly past a maximum length**

Given a word or character maximum, Claude Opus 5.6 can overshoot it by a little. Where the limit is loose, leave the prompt alone. Where it is strict, use Anthropic's word-limit text in the system prompt, which has the model aim for about 70% of the maximum. The text makes an exception for editing the user's own writing and for pieces written for a form or application, where the model should land just under the limit. Nearly every reply in Anthropic's tests then fit, and most came in about 20 percent below the maximum.